Executive commitment is one of eight dimensions in the readiness matrix of Anthropic's Enterprise AI Transformation Guide. An organization sits at "Building foundation" (1-2) when AI is viewed as an IT project. It reaches "Growing capability" (3-4) when the CEO is interested but has competing priorities. It is "Transformation ready" (5-6) when the CEO champions AI and there is a multi-year commitment.